A `null` value in the `content` field of a `compaction` block tells you two things about a Claude API message thread using threshold compaction (beta, `compact_20260112` edit). The input tokens reached the trigger, and the API stopped without producing a summary. The API stored nothing from that request. For that reason, the standard procedure that message threads follow after a refusal does not apply here, even if `stop_reason` reads `"refusal"`.

```json
{ "type": "compaction", "content": null }
```